**Weird one: an accepted artifact invite in our Claude compliance feed has an email ending in `@accepted-by-link.invalid`. Is the data corrupted?**

The data is fine, and that value is a deliberate placeholder. On a `claude_artifact_invite_accepted` activity from the Compliance API (`GET /v1/compliance/activities`), `invitee_email` normally holds the address the invitation was sent to. If the person accepted using an account with a different address, the field instead contains a placeholder ending in `@accepted-by-link.invalid`.

You can still recover the invited address. Take the `claude_artifact_invite_id` from the accepted activity, then find the `claude_artifact_invite_created` activity with the same invitation ID. Its `invitee_email` holds the address the invitation actually went to.